**Our prototype uses Claude Mythos 5.2 with Managed Agents async tools on the Claude API. The model lists are the same everywhere, so it should port straight to AWS, right?**

That assumption fails for exactly your model family. Async tools, the beta feature that keeps an agent responsive while tool calls run, support Claude Mythos 5.2, Mythos 5.1, and Mythos 5 on the Claude API and on Claude Models on Google Cloud (Anthropic managed). None of the three is listed for async tools on Claude Platform on AWS.

Those Mythos models are the only difference between the lists: 14 models on the first two platforms, 11 on AWS. To move to AWS, choose one of the listed models, such as Claude Fable 5.2 or Claude Opus 5.6. To keep Mythos 5.2, stay on the Claude API or use Google Cloud.